# Design note: platform packages in a Linux container image for the TypeScript Agent SDK

**Context.** Our service depends on `@anthropic-ai/claude-agent-sdk` (with npm, the command is `npm install @anthropic-ai/claude-agent-sdk`). The image build uses Yarn 1.x, and the service runs on x64 Linux with glibc. The SDK's native Claude Code binary arrives in a platform package, which is an optional dependency.

**Observation.** Linux platform packages come in variants for two C libraries, glibc and musl. Yarn 1.x does not apply npm's `libc` field, so it installs both variants, and the install is roughly twice as large. The cost is size, not correctness: Agent SDK v0.2.141 or later still launches the correct variant.

**Rejected option: skip optional dependencies.** That removes the binary we need too. The SDK would throw `Native CLI binary for <platform>-<arch> not found`, and we would have to install a `claude` binary separately and set the `pathToClaudeCodeExecutable` option to it.

**Decision.** After installing, the image build deletes the package that does not match the libc where the app runs. For our glibc runtime on x64, the musl package goes:

```bash
rm -rf node_modules/@anthropic-ai/claude-agent-sdk-linux-x64-musl
```

**Limits.** The command is specific to glibc on x64; the deciding factor is always the libc of the runtime environment. The step belongs in the image build only. On a development machine the deletion does not last, because Yarn reinstalls the package the next time dependencies change.